**Q: I came across an action called bump-plugin-shas in Anthropic's community plugins repo. What is it for?**

`bump-plugin-shas` is a composite GitHub Action in the anthropics/claude-plugins-community repository. It performs a nightly refresh of the pinned commit SHAs for external entries in a plugin marketplace, meaning entries whose plugin code lives in another repository and is fixed to one specific commit. The refresh is bot-free: it runs with the default GitHub token and does not rely on a GitHub App. The action is the companion to `validate-plugins`, the gate action in the same repository that checks the marketplace and changed plugins. `bump-plugin-shas` handles maintenance by moving stale pins forward to newer upstream commits.